Opening a site and listing what is on it can be requested in one turn. A Messages API response with Claude's browser use tool might start with a sentence of text, then ask for `navigate` with input `{"url": "https://example.com/docs"}`, then ask for `read_page` with input `{"filter": "interactive"}`. The executor, the part of your application that drives the browser, performs the navigation first and the read second. Each request is its own member `tool_use` block, so expect more than one per response.